**Decision guide: which research findings come first in synthesize-research**

The synthesize-research skill, from the product-management plugin in Anthropic's anthropics/knowledge-work-plugins repository, ranks findings on two measures. Frequency is how many participants or sources support a finding. Impact is how significantly it affects the user experience or the business. Both come out of thematic analysis, in which Claude is told to group observations into themes, count frequency across participants, assess impact severity, and note contradictions and surprises.

**Where does the finding fall in the priority matrix?**

| Frequency | Impact | Treatment |
|---|---|---|
| High | High | Top priority finding |
| Low | High | Important for specific segments |
| High | Low | Quality-of-life improvement |
| Low | Low | Note but deprioritize |

**How many findings are reported, and in what order?** The skill aims for 5 to 8 key findings and orders them by priority, defined as frequency x impact.

**What must each one carry?** It needs a finding statement of one clear sentence, evidence with source attribution, its frequency, its impact and a confidence level. Strong evidence earns High, suggestive evidence earns Medium, and an early signal earns Low.

**Do later sections use the same ranking?** They use different criteria. Opportunity areas, which cover unmet or underserved needs, the places where current solutions fall short and the new capabilities that would unlock value, are prioritized by potential impact. Recommendations, which state what to build, change or investigate further, are prioritized by impact and feasibility, and they are tied back to specific findings.